A parking-garage chatbot overwrites the "spaces available" figure in its opening message each turn. The developer plans a one-line model swap from Claude Haiku 4.5 to Claude Haiku 5.5 and expects no other work.

The swap brings in the preserved-thinking prefix check, which verifies that everything before a replayed `thinking` block is unchanged. Claude Haiku 5.5 runs it and Claude Haiku 4.5 does not, so the same overwrite can begin to fail. What happens depends on `prefix_mismatch_behavior`, the setting for failed checks. Observed on 2026-10-14 with an edited history on Claude Haiku 5.5:

| Setting | Result |
|---|---|
| `"error"` | 400 |
| `"drop_block"` | `prefix_binding_mismatch` drop |
| unset | `thinking_mismatch_allowed` entry |

Putting the fresh figure in the newest message keeps the history append-only, and the earlier reasoning then passes the check.